**Q: Security review question: does standardizing MCP tool names open up any new risks?**

According to SEP-986, no. The Model Context Protocol (MCP) proposal "Specify Format for Tool Names", created on 2025-07-16, lists its security implications as none and states that standardizing the tool name format does not introduce new security risks. That assessment is about the naming format itself: case-sensitive names of 1 to 64 characters using ASCII letters, digits, underscore, dash, dot and forward slash. It is not a statement about what individual tools do. SEP-986 has Final status and is preserved as a historical record, so for authoritative requirements your review should cite the current MCP specification and its changelog.